**A dashboard inside Claude that talks back**

A developer built a test dashboard that his local tool server shows inside Claude Desktop. He wants a button that tells Claude to investigate a failure, and he wonders why the dashboard could use a tool that he had switched off for Claude.

The dashboard is an interactive page from an MCP (Model Context Protocol) server. For third-party (3P) deployments, Claude Desktop v19.28495.1 (2026-12-15) changed these pages. A page can load from websites that only its server's resource list names. In Code, it can send Claude a message each time the person presses Allow once, which covers his button. Also in Code, it can use its own local server's tools that the person switched off for Claude, which explains what he saw. Tools that the organization blocks stay blocked.